**If I pick an advisor model that doesn't work with my agent's model, will I only find out halfway through a session?**

You find out earlier than that. Claude Managed Agents (beta, `managed-agents-2026-04-01`) validates the advisor, the more capable model named in a `{"type": "advisor", "model": ...}` entry of `multiagent.agents`, when you save the agent. Two conditions apply. The model has to be permitted as an advisor, and the combination of that model with the agent's own model has to be a pairing the platform allows. An ineligible pairing makes `agents.create` (`client.beta.agents.create` in the Python SDK) return a 400 error, so the problem appears at creation and not as a failure at runtime.